Grant writers at a small nonprofit use a tool where Claude searches the web for funding programs. After long searches, the screen shows only the tail end of the work, and the earlier findings are missing.

The cause is the continuation loop. When a server tool such as web search reaches the Claude Messages API's iteration limit, `stop_reason` is `pause_turn` and the turn spreads over several responses. The last one contains only the final part. Keep the paused responses as well, both to display the whole turn and to continue the conversation. In Python:

```python
parts = []
for _ in range(5):
    response = client.messages.create(
        model="claude-opus-5-6",
        max_tokens=4096,
        messages=messages,
        tools=[{"type": "web_search_20250305", "name": "web_search"}],
    )
    parts.append(response)
    if response.stop_reason != "pause_turn":
        break
    messages.append({"role": "assistant", "content": response.content})
```

If responses include a `container`, send its ID back too. Requests using Resumable Messages (beta) continue with a resumption token.